Logs from a Python debate-practice coach show an odd pattern: a non-streaming request is declined by Claude, and the follow-up call to the backup model fails with a 400 error. The original requests set `speed` and an effort level tuned for the main model.

The client-side refusal fallback middleware (beta), `BetaRefusalFallbackMiddleware` in Python, carries those settings into the retry as they are. It doesn't adapt them to the fallback model, so a `speed` or effort level that this model doesn't support produces that model's 400 error.

The remedy is on the fallback entry, the item in the middleware's list that describes one retry. A value there replaces the request's value, and `null` removes the field. An entry with `"speed": null` drops `speed` from the retry, and the effort level should likewise be set on the entry to one that the fallback model supports.